`PermissionPolicy` appears in two places in a C# agent definition for Claude Managed Agents (beta), and the two are separate. Set to `BetaManagedAgentsAutoPolicy` in the agent toolset's `DefaultConfig`, it means a toolset call can pause until the developer approves it. A custom tool, declared with `BetaManagedAgentsCustomToolParams`, is different: it runs without approval unless its own `PermissionPolicy` is set.

```csharp
// Toolset-level policy. A custom tool needs a PermissionPolicy of its own.
var toolset = new BetaManagedAgentsAgentToolset20260401Params
{
    DefaultConfig = new() { PermissionPolicy = new BetaManagedAgentsAutoPolicy() },
};
```